**`json_schema::transform()`: a pre-send step for raw schemas in Rust**

In the Claude Rust SDK, `anthropic::json_schema::transform()` works on a raw JSON schema meant for structured outputs, the feature that makes Claude's response follow a schema sent with the request. It moves constraints that the Claude API does not support into the descriptions of the fields. `minimum` is one such constraint:

```rust
json!({
    "type": "object",
    "properties": {
        "seats": { "type": "integer", "minimum": 1 },
    },
    "required": ["seats"],
    "additionalProperties": false,
})
```

A schema like this one goes through `anthropic::json_schema::transform()` before the request is sent. Unsupported features left in a raw schema return a 400 error.